Monthly content creation spending of $15,000 to $20,000 on writers, freelancers and agencies fell to less than 20% of that amount for some customers of a go-to-market AI platform that uses Claude. The claim appears in Anthropic's case study of the company. It was made by Kyle Coleman, the Chief Marketing Officer of that platform, Copy.ai.